Something went wrong, or you have a comment for Anthropic about the Claude Duet research preview on your Pro, Max, or Ultra plan? You don't need to leave the conversation to say so. Describe the situation in ordinary language in your chat, and the report is forwarded to the team at Anthropic by Claude Duet itself.